**Limiting Claude Desktop sign-in to your claude.ai organization**

A consultancy pays for a company Claude workspace, but its operations manager keeps finding staff signed in to the desktop app on work laptops with accounts from elsewhere. Reminders in the team chat haven't changed much.

The Claude Desktop policy has a key for this: `forceLoginOrgUUID` restricts which claude.ai organizations can sign in to the app. It requires Claude Desktop v1.2581.0 or later. On Linux, where the app is in beta, a policy that sets only this key goes in `/etc/claude-desktop/managed-settings.json`:

```json
{
  "forceLoginOrgUUID": "xxxxxxxx-xxxx-xxxx-xxxx-xxxxxxxxxxxx"
}
```

The placeholder is replaced with the claude.ai organization ID, which appears in claude.ai admin settings. It is the same ID that Claude Code's own `forceLoginOrgUUID` setting takes. Check it carefully before deploying, because a wrong ID shuts your own people out of Claude Desktop.